**Replacing home-made text-merging code**

Benedikt wrote fifty lines of Python that append streamed fragments to a string, then swap in the finished message when it shows up. He would rather not maintain them for his legal-research prototype.

The Anthropic Python SDK ships a helper for Claude Managed Agents (beta): `accumulate_managed_agents_event`, imported from `anthropic.lib.sessions`. It folds `event_start`, `event_delta` and the buffered event into one snapshot, and it replaces the preview when the buffered record arrives.

```python
from anthropic.lib.sessions import accumulate_managed_agents_event

snapshot = None
with client.beta.sessions.events.stream(
    session.id,
    event_deltas=["agent.message"],
    betas=["managed-agents-2026-04-01"],
) as stream:
    for ev in stream:
        if ev.type in ("event_start", "event_delta", "agent.message"):
            snapshot = accumulate_managed_agents_event(snapshot, ev)
        elif ev.type in ("session.status_idle", "session.status_terminated"):
            break
```

Each call takes the current snapshot and an event and returns the new snapshot. The rule is one accumulator per stream connection, so if Benedikt also streams child threads, each watcher keeps its own `snapshot` variable.